Weekly dependency reports at a food-delivery startup come from an agent connected to GitHub. The platform lead asks that the code starting each run spell out which revision of the agent it refers to, since today it passes just an identifier.

Claude Managed Agents supports this in the Ruby SDK's beta method `client.beta.sessions.create`. Besides the short form `agent: agent.id`, the `agent:` parameter accepts a typed hash naming both the agent's ID and its version. That form works for an agent that declares MCP (Model Context Protocol) servers:

```ruby
session = client.beta.sessions.create(
  agent: {type: "agent", id: agent.id, version: agent.version},
  environment_id: environment.id,
  async_tools: {type: "enabled"},
  vault_ids: [vault.id]
)
```

The agent must already exist, created with `client.beta.agents.create`. The `vault_ids` array attaches the vault holding the credentials for the agent's MCP server URLs, because the agent's own declaration has no auth.